# Design note: organization controls from the December 17, 2026 release

An admin planning a rollout of Claude Code 2.1.352 has several changes to account for across the terminal, Slack and the web.

**Plugin provenance.** Suppose developers use a plugin and the organization keeps a vetted copy in a marketplace it manages. The `pluginRedirects` managed setting, added in this release, moves users to that copy. The plugin's enabled state and its non-secret options are carried over.

**Usage visibility.** `OTEL_LOG_TOOL_NAMES` was introduced for OpenTelemetry output. It records the names of MCP tools, skills and plugins in the tool, `skill_activated` and `plugin_loaded` events, and it leaves tool inputs out. It suits the question of which extensions people actually use.

**Domains for Claude Tag.** Claude Tag, which people address by mentioning Claude in Slack, has access bundles that list allowed domains. Those domains gained path patterns, so an admin can open only some paths on a domain.

**Effort in Slack.** Claude Tag also gained effort control. Mentioning Claude with `!effort` plus a level, for example `!effort xhigh`, sets how hard it works in that thread.

**Turning models off.** Claude Code on the web changed how a scheduled task behaves after the organization disables its model. A Sonnet task, for instance, began usually running on the newest allowed Sonnet, where it had previously switched to Opus. The word "usually" matters: this outcome was not described as guaranteed.